**Does a failed clone of a reference repo kill the whole session?**

*Our Claude Code self-hosted sessions often include extra repos that Claude only reads. I assumed any `checkout` hook failure ends the session. True?*

Only sometimes. When the `checkout` lifecycle hook, which replaces the runner's clone step, fails for a repository the session only reads from, such as one added to a running session, the runner skips that repository and moves on to the rest. It posts a `Skipped` step to the session and tries to remove anything the hook left at the checkout path. The session still fails if skipping leaves it with no repository at all, and it also fails when the affected repository is one it pushes results to. Self-hosted environments are a public beta on Team and Enterprise plans.